**Q: I administer Claude Code for our company. Is there a switch for `--plugin-dir` and similar options, or are those always available to users?**

They can be switched off. Through Claude Code's managed settings, an administrator can turn off three things: the `--plugin-dir` flag, the `--plugin-url` flag, and the `CLAUDE_CODE_PLUGIN_DIRS` environment variable.

`--plugin-dir` is the flag that points Claude Code at a plugin directory, as in this command, which lists what a cloned plugin contains:

```bash
claude --plugin-dir <plugin directory> plugin details <plugin name>
```

Turning off these flags and the variable is its own control. It is separate from allowlisting or blocklisting marketplace sources, which managed settings also offer.